A single controlled channel for network access is created on macOS by a Seatbelt profile that allows communication with only one specific localhost port, where filtering proxies listen. Linux reaches the same end through the filesystem: with its network namespace removed entirely, the sandboxed process can send requests only over Unix domain sockets that are bind-mounted into the sandbox and served by proxies on the host. Both routes are part of network isolation in Anthropic Sandbox Runtime (`srt`).